# The dispatcher, the sandboxes, and the servers: why shutdown order matters

A Kubernetes deployment of self-hosted Claude Managed Agents has three parts that an operator stops before upgrading to 0.20.0: the servers, the sandbox pods, and the dispatcher, which manages those sandboxes. The order comes from one dependency. A sandbox can hold memory store files that it hasn't saved, and it loses them if it is stopped while no server is running. The maintenance window therefore opens with the servers up, and they are the last thing to go down.

Before any of this, turn off automated sync in Argo CD or any similar tool that manages the deployment. An active sync can undo your changes and restart the pods that you stopped. Sync comes back on only when everything runs again and the tool's source matches what you deployed.

The sequence has four stages. Sessions finish first. Next, sessions on workers outside the sandbox chart are stopped gracefully. The third stage removes the dispatcher and the sandbox pods, once per environment, with only the namespace after `-n` changing:

```bash
kubectl -n cma scale deployment cma-dispatcher --replicas=0
kubectl -n cma wait --for=delete pod -l anthropic.com/role=dispatcher \
  --field-selector=status.phase=Running --timeout=2m
kubectl -n cma delete pod -l anthropic.com/role=sandbox
```

The fourth stage stops the servers. Their Deployment is found by label and stored in `$server`:

```bash
server=$(kubectl -n cma-server get deployment -l anthropic.com/role=server -o jsonpath='{.items[*].metadata.name}')
echo "$server"
kubectl -n cma-server scale deployment/$server --replicas=0
kubectl -n cma-server wait --for=delete pod -l anthropic.com/role=server --timeout=90s
```

Run the lookup and the `echo` at the start of the window, before the first stage. Empty output means you should check that `kubectl` points to the right cluster.